**Auditing a pick after the chat is closed**

A user who returns to a hill-climb later, with no conversation to reread, should still be able to confirm why one variant of a Claude-powered app was recommended. `/claude-api hillclimb` makes that possible by putting each per-row metric on the rows, in the status table and in the report. Cross-case figures like inter-rep consistency get a per-variant table in `metrics.md`, rendered by the full viewer, because a prose description alone doesn't carry the comparison. Together with `report.html`, `narrative.md` and the `vN/` files, this record lives in the flow directory.